`egress.mode: gateway` in a sandbox values file brings a requirement for self-hosted Claude Managed Agents on Kubernetes first installed at 0.15.0 or earlier: that file must name the server's two Services, or `helm upgrade` fails. When the server values file has `earlierNames: true`, add the following to each such sandbox values file:

```yaml
egress:
  gateway:
    serverService: cma-onprem
    serverEgressService: cma-onprem-egress
```

Under `earlierNames: false`, the two values are `cma-server` and `cma-server-egress`.